**If a Claude API organization is HIPAA-enabled, is it harmless to leave the thinking titles beta header on as long as `display` isn't `"titles"`?**

No, the header alone causes the failure. Thinking titles, the beta Messages API feature that streams short status lines while Claude thinks, aren't eligible for HIPAA readiness. In a HIPAA-enabled organization, any request that sends `thinking-display-titles-2026-12-01` returns a 400 error, so changing only the display value doesn't fix it.

Two changes are required in such an organization. Omit the titles beta header, and set `thinking.display` to something other than `"titles"`. Dropping only the header fails too, because `"titles"` without the beta header also returns a 400 error.